Debugging a rejected Claude Sonnet 5.6 call can begin with a pair of questions. Does the request force a tool call, prefill the start of the reply, or set sampling parameters? Did the application change an earlier turn and also pass thinking blocks, the model's prior thinking content, back in? A yes to the first points to request settings, and a yes to the second points to preserved thinking. Those are the two sources of a 400 error that Anthropic names in the reference material for `claude-sonnet-5-6`.